"Why do we dress up every FAQ snippet as a fake document?" a new hire at a camping-gear retailer asked in the summer of 2025. The answer was citations: the team's product-advice bot searched a custom knowledge base, and wrapping each hit as a document was their trick for getting Claude to credit its sources.

That trick stopped being necessary on July 3, 2025, when Anthropic launched search result content blocks in beta. Anthropic said the blocks matched the citation quality of web search and eliminated the need for document workarounds in custom knowledge base applications. The retailer's search tool could return its hits as search results with source attribution, and Claude cited them automatically in its responses. At launch, the team had to turn the feature on with the beta header `search-results-2025-06-09`.